**Claude for M365 dictation: alternatives on third-party platforms**

Claude for M365 dictation, which lets users speak prompts instead of typing them, is not offered when Claude for M365 connects through a third-party platform such as Amazon Bedrock, Google Cloud Vertex AI, Microsoft Foundry, or an LLM gateway. Users in those environments can still dictate by other means. One option is the operating system's built-in dictation, and the other is the dictation feature of their Office application.